**Q: Publishing from a Cowork task gave me `403 Package registry is download-only`. Is that Cowork's doing?**

A: Yes. npm shows only that short form of Cowork's message for a blocked publish command. The full message reads:

```text
Package registries are download-only inside Cowork: publishing, unpublishing and account changes are blocked. Run those commands in a terminal on your own computer.
```

Run the publish command yourself from your own terminal, in the folder you connected to the task. The limit covers `registry.npmjs.org`, `registry.yarnpkg.com` and `crates.io`. It doesn't apply when **Which sites to allow** is **Any website**, when **Domain allowlist** is **All domains**, or when your organization deploys Claude Desktop with its own model provider.